Give the Claude Platform web fetch tool a specific URL and it does two things: it fetches the content at that address and reads it. The tool suits cases in which the developer already knows which pages matter. Web fetch is a server tool, meaning the Claude API runs it internally, so the developer does not handle execution. Its basic version is `web_fetch_20250910`.